**How do I keep Claude Code away from our .env files, and away from curl, without making it ask about every git command?**

Put both kinds of rule in managed settings, the Claude Code settings file that a platform team or IT admin deploys to engineers:

```json
{
  "permissions": {
    "deny": [
      "Read(.env*)", "Read(./secrets/**)",
      "WebFetch", "Bash(curl *)", "Bash(wget *)"
    ],
    "allow": ["Bash(git *)", "Bash(make test)"]
  }
}
```

The two `Read` entries under `permissions.deny` stop Claude's file tools from reading the project's `.env` files and its `./secrets` folder, and by default they keep sandboxed commands out too. The remaining deny entries block the WebFetch tool and the usual `curl` and `wget` commands. Whatever matches `permissions.allow`, here `git` commands and `make test`, runs with no prompt. These tool-level denies don't cut shell commands off from the network in general; the `sandbox` setting handles that.